Japan's first private think tank, established in 1965, merged with Nomura Computer Systems, the company that introduced Japan's first commercial computers. The firm that resulted operates in four business segments, which Anthropic's case study lists as Consulting, Financial IT Solutions, Industrial IT Solutions and IT Platform Services. It carries the same name as the think tank: Nomura Research Institute, abbreviated NRI.